**Unknown AWS account 915198916910 in our logs**

*Account 915198916910 shows up in denied KMS events. Not one of ours. Who is it, and can I ignore everything from it?*

That is the `userIdentity.accountId` on the expected access-denied errors that Anthropic's key checks leave in CloudTrail. If you use customer-managed encryption keys (CMEK) with Claude Platform or Claude Enterprise, Anthropic checks the key when it is verified, attached to a workspace, or viewed on claude.ai, and each check logs four of these errors.

Don't ignore events on the account ID alone. Treat an event as an expected check error only when `requestParameters.encryptionContext.associatedData` is also `Y21lay12YWxpZGF0aW9u` and `resources.ARN` is your key's ARN, in the form `arn:aws:kms:<REGION>:<AWS_ACCOUNT_ID>:key/<KEY_ID>`.